`archived_at` and `cancel_initiated_at` are nullable timestamps on the Message Batch object returned by the Claude API's beta Create a Message Batch endpoint (`POST /v1/messages/batches`). Each is either an RFC 3339 datetime string or null. `archived_at` is the time at which the batch was archived and its results became unavailable. `cancel_initiated_at` is the time at which cancellation was initiated, and it is specified only if that happened.